A platform engineer at a logistics firm wants the data science team to run Claude Code under different rules from the rest of the company. So far she has been emailing a settings file around and asking people to copy it.

The Claude Code Managed Settings API can store those rules centrally for one RBAC Group. She sends `POST /v1/organizations/claude_code/managed_settings/rbac_groups/{rbac_group_id}`, the endpoint named Set RBAC Group Claude Code Managed Settings. The same call covers both cases: it creates the group's Claude Code managed settings if none exist, and it replaces them if they do.

This API is in beta and open to Claude Enterprise organizations only. Her request needs the header `anthropic-beta: ce-claude-code-managed-settings-2026-10-06` and an organization-level Admin API key with the `write:claude_code_managed_settings` scope. While the organization is in `organization` mode, the write changes no member's settings until it switches to `rbac_groups` mode.